Product counsel suspects a new feature has quietly outgrown what the company tells its users publicly about their data. The pia-generation skill in Anthropic's privacy-legal plugin makes this check part of every Privacy Impact Assessment: the processing is cross-checked against the privacy policy commitments stored in the plugin's config CLAUDE.md, and every mismatch is flagged. It lists three common kinds of drift. The policy says "we collect X, Y, Z" while the feature collects W, so the policy needs updating or collection of W stops. The policy says "we don't sell data" while the feature shares with an ad partner, which might be a CCPA sale. The policy keeps data "as long as your account is active" while the feature keeps it post-deletion. In each case either the policy or the processing has to change before launch.